To look into the projects, datasets, recipes, ML and agents held in Dataiku, an agent needs a connection to Dataiku and tools that it can call. Typed MCP (Model Context Protocol) tools serve that inspection role in a plugin that Dataiku made for the Claude plugin marketplace. The plugin's name is Dataiku Headless.